**`high`: the effort level Claude Sonnet 5 starts from**

`high` is the default value of the effort parameter on Claude Sonnet 5, and it was also the default on Claude Sonnet 4.6. The effort parameter tunes Claude's intelligence against its token spend, so that capability can be traded for faster speed and lower costs. At `high`, token usage and intelligence are balanced in a way that suits most use cases.